**Q: I just created a workspace on Claude Platform with the default storage. Can a person at Anthropic ever read my prompts?**

Yes, within a defined process called Anthropic Human Review. Anthropic's automated safety monitoring checks your prompts and responses, and a small, specialized team of approved reviewers at Anthropic can review what that monitoring finds. No other team reviews those findings.

For new workspaces that use Anthropic-managed storage, Anthropic Human Review is on by default, so a fresh workspace on that storage starts with it enabled. The reviewers access your data only while Anthropic Human Review is on.